**Q: I'm new to this. My call for Claude Academy enrollments returns just 20 records and we have far more. How do I get the rest?**

Twenty is the default page size of the Claude API's beta List Academy Enrollments endpoint. Set the `limit` query parameter anywhere from `1` to `1000` to change the items per page. Each response also includes `next_page`, a string or null. Send that token as the `page` query parameter (1 to 1024 characters) in your following request to fetch the next page.

```bash
curl -G https://api.anthropic.com/v1/organizations/academy/enrollments \
    -H 'anthropic-version: 2026-10-21' \
    -H "Authorization: Bearer $ANTHROPIC_API_KEY" \
    -d limit=1000 \
    --data-urlencode "page=$NEXT_PAGE"
```

`$NEXT_PAGE` holds the previous response's `next_page` value. The endpoint takes an Admin API key with `read:academy` and serves only Claude Enterprise organizations without HIPAA readiness enabled.